**Q: We upgraded from Team to Enterprise, and now nobody can open claude.ai/design. Did it shut down early?**

Standalone Claude Design stays available until December 14, 2026, so it's more likely off for your organization or missing from people's roles. That can happen after an upgrade from a Team plan to an Enterprise plan. An Owner turns it back on in Organization settings > Claude Design.

If your organization uses custom roles, there's a second step: the Owner adds Claude Design [standalone] to each person's role. While the standalone version is off, no one can open it, move projects to Claude, or download them, so get it fixed before the closing date.